# How to write the network code of a Python MCP server

These steps follow the Python guide for MCP (Model Context Protocol) servers in the mcp-builder skill, which Anthropic publishes in its anthropics/skills repository.

**Step 1: Make network and I/O code asynchronous.** The guide says always to use async/await for network requests and I/O operations. It contrasts two versions of one function, and marks the synchronous `requests.get` version as bad because it blocks:

```python
# Good: Async network request
async def fetch_data(resource_id: str) -> dict:
    async with httpx.AsyncClient() as client:
        response = await client.get(f"{API_URL}/resource/{resource_id}")
        response.raise_for_status()
        return response.json()

# Bad: Synchronous request
def fetch_data(resource_id: str) -> dict:
    response = requests.get(f"{API_URL}/resource/{resource_id}")  # Blocks
    return response.json()
```

**Step 2: Move the repeated request code into one function.** Common functionality belongs in reusable functions. The guide's shared helper takes an endpoint, a method that defaults to `"GET"` and any extra keyword arguments. It sets `timeout=30.0`, calls `raise_for_status()` and returns the parsed JSON:

```python
async def _make_api_request(endpoint: str, method: str = "GET", **kwargs) -> dict:
    '''Reusable function for all API calls.'''
    async with httpx.AsyncClient() as client:
        response = await client.request(
            method,
            f"{API_BASE_URL}/{endpoint}",
            timeout=30.0,
            **kwargs
        )
        response.raise_for_status()
        return response.json()
```

**Step 3: Annotate parameters and return values.** Type hints are annotations that declare what kind of value a function accepts or returns, and the guide wants them throughout the server. Import `Optional`, `List`, `Dict` and `Any` from `typing`, then annotate each signature:

```python
from typing import Optional, List, Dict, Any

async def get_user(user_id: str) -> Dict[str, Any]:
    data = await fetch_user(user_id)
    return {"id": data["id"], "name": data["name"]}
```

Here `user_id` is declared as a string, and the result is a dictionary with string keys and values of any type.